Ife teaches an evening coding class, and one student's Claude Code install has just died. The student ran `curl -fsSL https://claude.ai/install.sh | bash`, which downloads the install script and pipes it to Bash, and got `curl: (56) Failure writing output to destination`. Ife has to decide whether to simply rerun it or look for a deeper problem.

After a `curl: (56)` or `curl: (23)` failure from this piped command, the next move is to test whether the machine can reach `downloads.claude.ai`. If the server is reachable, the earlier failure was likely intermittent, and retrying the same install command is the right step.

An alternative install method is the other option. On the student's Mac that can be Homebrew:

```bash
brew install --cask claude-code
```

Unlike a native install, a Homebrew install doesn't update itself by default.